Claude Code, the Claude Agent SDK, and Claude Managed Agents sit at a higher level than Anthropic's direct Claude API tooling: they provide the agent loop, tool execution, and runtime. The `ant` CLI, the client SDKs, and the libraries are for calling the Claude API yourself, which means that you send each request and handle each response.